**Our cost plan for a Claude app leans on a feature I used on another project. This one runs on Amazon Bedrock. Safe to count on it?**

Look it up first. Whether a Claude Platform feature is available on Amazon Bedrock, Vertex AI or Microsoft Foundry changes across releases, so neither your memory of the other project nor an old note settles the question. A cost profile checks per-platform feature availability in current documentation and never assumes it.

Go through each feature that the plan relies on and confirm it for Bedrock specifically before you size any savings from it. If the application also targets Vertex AI or Microsoft Foundry, repeat the lookup for each of those platforms.